**Q: Hi, first MCP server here! Which characters am I allowed to put in a tool's name? Are dots or slashes okay?**

Both were allowed under SEP-986, the Model Context Protocol (MCP) proposal on tool name format that was created on 2025-07-16 and reached Final status. Its allowed characters are:

- uppercase and lowercase ASCII letters (A-Z, a-z)
- digits (0-9)
- underscore (`_`)
- dash (`-`)
- dot (`.`)
- forward slash (`/`)

Names such as `admin.tools.list` and `user-profile/update` fit that set. Only ASCII letters are listed, so accented or non-Latin letters fall outside it. Since SEP-986 does not reflect protocol changes made after it was finalized, compare this list with the current MCP specification and its changelog, which are authoritative.